The Claude for Nonprofits plugin is installed by default for verified nonprofits. It includes an AI use policy lookup skill, which lets staff ask Claude "can I use Claude for this?" and get an answer from the organization's own rules. The plugin needs both Skills and Cowork turned on for the organization. Cowork is the mode where a person hands Claude a whole task and it works through it across files and connected tools.